What if a file frame carries a label answer that an AI security server has never seen? In Claude Enterprise Inference hooks, where file checks are in beta, the server treats it like a read that Anthropic skipped or didn't finish, which is `not_checked`. The rule must define an outcome for that answer and for `unreadable`, given when a file can hold a Microsoft Purview label but Anthropic couldn't read one. The remaining answers are `found`, with the labels listed, and `not_applicable`, for file kinds Anthropic doesn't read labels from. All four appear in the frame's `sensitivity_labels.type` field.